A coding bootcamp instructor wants capstone projects that resemble real products, and she needs solid reading to assign for each one. Scattered blog posts have left her students with demos that go no further.

Claude is designed to excel in a variety of tasks, and Anthropic publishes in-depth production guides for building five common use cases with it:

- **Legal summarization:** summarizing legal documents to extract key information and expedite research.
- **Commerce agent:** shopping and merchant agents built from an open-source blueprint.
- **Ticket routing:** classifying and routing customer support tickets at scale.
- **Content moderation:** content filtering and general moderation.
- **Customer support agent:** intelligent, context-aware chatbots for support interactions.

She can give each student team one use case and have it build the capstone by working from the matching guide.